Manual cache control is the form of Claude API prompt caching in which `cache_control` is attached to specific content blocks instead of the top level of the request. It is the choice when fine-grained control over what gets cached is needed. The alternative, automatic caching, uses a single top-level `cache_control` to cache the last cacheable block. A manually marked block in the TypeScript SDK looks like this:

```typescript
{
  type: "text",
  text: "You are an expert on this large document...",
  cache_control: { type: "ephemeral" },
}
```